A developer at a candle-making supplies shop keeps her Claude API key loaded in every terminal, and she keeps switching `ant` CLI profiles in the hope that her workspace-management calls will finally run with admin rights. Two environment variables decide which credential goes out.

As long as `ANTHROPIC_API_KEY` has a value, the Claude SDK and the `ant` CLI authenticate with that key and pass over the token. To manage a Claude Console organization with an `org:admin` token, a short-lived credential that reaches the whole organization, she clears the key and exports the token:

```bash
unset ANTHROPIC_API_KEY
ant auth login --profile admin --admin
export ANTHROPIC_AUTH_TOKEN=$(ant auth print-credentials \
  --profile admin --access-token)
```

From then on, every call that the SDK or CLI makes from that shell carries the exported token, no matter which profile is active. The sign-in itself needs the admin role.